**What the extra tokens bought at higher effort in Claude Code**

Token totals tell you that a max-effort Claude Code session used more than a low-effort one, but they do not show where the spending went. The output does. When one prompt has been run at low, default and max, the gap in how much each run built corresponds to the gap in what each run cost. To see it, place the three resulting scripts side by side and compare them.